**Minimal Python example of a Managed Agents agent with an MCP server?**

This creates a Claude Managed Agents (beta) agent on `claude-opus-5-6` connected to a GitHub Model Context Protocol (MCP) server:

```python
agent = client.beta.agents.create(
    name="GitHub Assistant",
    model="claude-opus-5-6",
    mcp_servers=[
        {
            "type": "url",
            "name": "github",
            "url": "https://api.githubcopilot.com/mcp/",
        },
    ],
    tools=[
        {"type": "agent_toolset_20260401"},
        {"type": "mcp_toolset", "mcp_server_name": "github"},
    ],
)
```

The `mcp_servers` list declares the server, and `tools` holds two entries: `agent_toolset_20260401`, the built-in agent toolset, and the `mcp_toolset` for the server. The string `github` has to be identical in `name` and `mcp_server_name`. Credentials are absent here because they are supplied from a vault at session creation. Amazon Bedrock uses AgentCore Gateways in place of server URLs.